**The most useful uploads for the law-student plugin**

Same-professor past exams carry the highest signal of any exam prep material a student can give Anthropic's claude-for-legal law-student plugin. For its writing and IRAC-practice skills, the prized item is a graded essay bearing the professor's feedback, described as "gold". An outline need not match a current class to help, since format carries over between subjects. These ratings come from the materials intake of the plugin's setup skill, `/law-student:cold-start-interview`.